Authorization Code flow with PKCE, under OAuth 2.1, is the security method used when an AI assistant connects to a Kiteworks instance through one particular Claude marketplace plugin. That plugin is the Kiteworks MCP Server, built on the Model Context Protocol (MCP), whose feature list presents this method under the heading OAuth 2.1 Security.